On a wholesale supplier's order form, buyers keep mistyping fields, and the agent watching along cannot tell which entry is wrong until the buyer reads out an error.

For real-time validation assistance, the Form Completion Assistant use case in the partner-built Zoom plugin (Anthropic's knowledge-work-plugins repository) marks each field as the customer leaves it, so an agent in a Zoom Cobrowse SDK session can see validation errors and give guidance.

```javascript
form.addEventListener("blur", (e) => {
  if (e.target.validity.valid) {
    e.target.classList.add("valid");
  } else {
    e.target.classList.add("invalid");
  }
}, true);
```

The listener is attached once, to the form, with `true` as the third argument so that it runs in capture mode. It checks `e.target.validity.valid` and adds either the `valid` or the `invalid` class to the field that lost focus.